**Valid lifetime orderings for a system marker and an automatic tail**

Claude API prompt caching requires longer-lived entries to precede shorter-lived ones. In an agent loop, the explicit system marker comes before the automatically cached conversation tail. Raising only the tail to an hour leaves the marker at its 5-minute default and violates that order. The opposite arrangement, shown below, is permitted: an hour for the system prefix and 5 minutes for the tail. For an hour-long tail on platforms and models with automatic caching, both the marker and the top-level `cache_control` field need `ttl: "1h"`.

```json
{
  "system": [
    {"type": "text", "text": "<static prefix>", "cache_control": {"type": "ephemeral", "ttl": "1h"}}
  ],
  "cache_control": {"type": "ephemeral"}
}
```